# A timeline of customer follow-ups in /draft-response

Anthropic's customer-support plugin, published in the knowledge-work-plugins repository, includes a skill named /draft-response that sets a follow-up cadence, meaning how soon a support agent should contact a customer again. Ordered from the shortest interval to the longest, it runs as follows.

- **Within 24 hours:** send notes on the action items from a meeting, then check on them again at their deadline.
- **Daily:** follow up on a critical open support issue until it is resolved.
- **Every 2-3 days:** follow up on a standard open support issue.
- **After 2-3 business days:** follow up on a question that has gone unanswered.
- **After 1 week:** return to a customer who received bad news, to check on impact and sentiment.
- **No fixed interval:** general check-ins happen as needed for ongoing issues.

Consider an agent who turns down a feature request with the skill's template for that case. The message acknowledges why the capability would be valuable, says it isn't planned in the near term, and gives an honest, respectful primary reason, such as a narrow use case or a conflict with the architecture direction. It lists alternatives or workarounds and mentions that the request has been documented in the feedback system. It then asks, "Would any of these alternatives work for your team?"

Should the customer not reply, the skill has a template for following up after silence. That short message recalls what was sent and on which date, restates briefly what the agent needs or is offering, and tells the customer that if now isn't a good time, they can say when would be better.